**How to move files in and out of a Managed Agents session with the Files API**

A Managed Agents session has a sandbox in which the agent works, and the Claude Files API carries files into and out of it. An upload returns a `file_id`, which identifies the file from then on.

1. **Give the agent its input.** There are two routes. You can mount an uploaded file in the sandbox as a session resource, where it appears read-only under `/mnt/session/uploads`. You can also refer to its `file_id` in an `image` or `document` block of a `user.message` event.

2. **Direct results to the output directory.** Files that the agent writes to `/mnt/session/outputs/` can be downloaded through the Files API. If you want a report back, ask for it to be written there.

3. **List the session's files.** The `scope_id` parameter restricts a file list to one session, and it works under a Managed Agents beta header. In the SDKs, call it through the Files beta namespace (`client.beta.files` in Python) and supply the beta. Python, TypeScript, PHP and Ruby take it in `betas`, C# and Go in `Betas`, Java through `.addBeta()`, and Rust through `.add_beta()`.

4. **Read the list response correctly.** With `anthropic-beta: managed-agents-2026-04-01` and without `files-api-2025-04-14`, responses use the stable shapes, with one compatibility allowance on `GET /v1/files`. That endpoint still accepts `before_id` and `after_id`, though neither can be combined with `page` or `ids[]`. Its response adds `has_more`, `first_id` and `last_id` next to `next_page`. Later Managed Agents beta versions return the plain shape without these additions.